For a class project, Devi published her Zoom meeting demo on GitHub Pages and then found no place to change what the server sends. GitHub Pages doesn't support custom headers, and SharedArrayBuffer, the shared-memory API behind gallery view of up to 25 videos in the Zoom Meeting SDK Web, requires cross-origin isolation, normally enabled with headers. The Zoom plugin's SharedArrayBuffer guide handles GitHub Pages with the Service Worker method, which needs no custom headers. It has three steps. Devi downloads `coi-serviceworker.js` from gzuidhof/coi-serviceworker on GitHub, places the file in the repository root, and adds it to her HTML before other scripts:

```html
<script src="coi-serviceworker.js"></script>
```

The guide notes that this method adds slight overhead and requires service worker support.